**Q: When does Claude Code come into Anthropic's sample modernization schedule, and what gets produced at that stage?**

The example timeline in Anthropic's Code Modernization Playbook has teams deploy Claude Code in weeks 3-4 to analyze legacy code. AI agents read the legacy programs, extract business logic and document hidden dependencies. Teams generate initial translations to Java or Python, create data flow diagrams and identify technical debt patterns. They also build a proof of concept that modernizes a critical subroutine or calculation routine and shows side-by-side execution with identical outputs. The playbook says this phase reveals complexities such as implicit precision handling and undocumented business rules, which provides crucial insights for the production migration.